Six months after release, a new contributor to Tomás's deployment plugin asks why the command wasn't given a shorter name. Tomás no longer remembers what he rejected or why.

The marketplace guide in the plugin-dev plugin's command-development skill, which covers Claude Code slash commands, recommends writing the reasoning into the command file as an HTML comment. The comment lists the alternatives considered and shows how the final name balances three qualities: discoverability, brevity and uniqueness. The guide's illustrative example reads:

```markdown
<!--
NAMING DECISION:

Command name: /deploy-app

Alternatives considered:
- /deploy: Too generic, likely conflicts
- /app-deploy: Less intuitive ordering
- /my-plugin-deploy: Too verbose

Final choice balances:
- Discoverability (clear purpose)
- Brevity (easy to type)
- Uniqueness (unlikely conflicts)
-->
```

With such a note in Tomás's file, the contributor could read each rejected name beside the reason it lost.